**Q: In the Code w/ Claude 2026 session "Claude & the self-driving company," how is company activity recorded? One place or many?**

One place. The session describes a single log that holds all of a company's unstructured activity, and it names coding sessions, Slack and calls as examples of that activity. The log is append-only, which means new entries are added to it and existing entries are left as they are. This shared record belongs to the session's larger theme, which is making company operations fully legible to Claude.